Rate limits appear at two levels in the Anthropic Python SDK. At the workspace level they can be listed and also changed with an `update` method, while the organization-level resource offers listing alone. The organization's limits arrive as `SyncPageCursor[OrganizationRateLimit]` from GET /v1/organizations/rate_limits, and the method that fetches them is `list(**params)` on `client.organization.rate_limits`.

```python
# client is the SDK client
org_limits = client.organization.rate_limits
org_limits.list()  # SyncPageCursor[OrganizationRateLimit]
```